**The version on `agents.update` (Claude Managed Agents)**

`agents.update` changes an existing agent in the Claude Managed Agents API, which is in beta under the `managed-agents-2026-04-01` header. The agent's current version acts as a concurrency key on this call, and passing it is optional rather than required. A caller can therefore update an agent without the version round trip, meaning without first looking up the current version in order to send it back.